To test a shopping or merchant agent against your own catalog and gate changes in CI, you want an eval suite rather than spot checks. The Claude for commerce blueprint's Claude Code plugin can generate one, complete with a replay gate for CI, a starting set of cases based on your catalog, and a runner. The command that sets this up is:

```
/author-commerce-evals
```